During a pause in a museum-exhibit research job, a curator asks for one more archive to be searchable. The developer adds its host to the session's tools, and the lead agent can now read it, but the image-credits helper still cannot.

A tools update on an idle multiagent Claude Managed Agents session changes only the domain lists of the coordinator, the lead agent. The new `web_search` and `web_fetch` lists bind every thread from its next turn. A roster agent's own lists, however, keep the values they had at session create.

Since allow-lists intersect, a helper whose own `allowed_domains` lacks the archive remains shut out. Tightening works everywhere: a host added to the coordinator's `blocked_domains`, or removed from its `allowed_domains`, is closed to all threads from their next turn. Widening a helper's own list takes effect only in a session created with the new list.